An organization that wants to see the marketplaces holding its Plugins, look one up, change one's default installation setting, or test a marketplace from a public GitHub repository or a `.zip` upload has five operations available in the Claude API. Two of them use GET (list and get), and three use POST (update, validate repository and validate archive). All five share one base path:

```
/v1/organizations/plugin_marketplaces
```

The Claude API reference documents them among its beta organization endpoints under the name Plugin Marketplaces.